An architecture firm has its staff on the claude.ai Team plan. One developer there, who maintains a tool that drafts project proposals, wants to pull usage and spending numbers by script and starts looking for a key to do it with.

The legacy Usage and Cost API reports historical API usage and cost through `/v1/organizations/usage_report/messages` and `/v1/organizations/cost_report`. It is part of the Admin API, and the Admin API isn't available to organizations on the claude.ai Team plan. The firm's Team plan organization therefore can't call these endpoints.

The developer should find out whether the firm also has a Claude Console organization. A company that has one can use the Admin API with that organization, authenticating with an Admin API key (`sk-ant-admin01-...`) or another Admin API credential. A new reporting integration for that organization should use the Usage and Cost Analytics API (beta).